**Offline access follows your billing method**

**Offline access** is the toggle on a Linked billing app's **Permissions** tab that makes refresh tokens available (Claude Platform, beta). How your back end bills decides its position:

* Billing only with the operator service account's own credential: leave it off.
* Billing with customers' own access tokens: turn it on.

The second method applies when code you don't fully control, such as an agent in a sandbox, calls Claude for a customer, or when you want every billed request to use the customer's own access token.